**A new hire at our satellite office can't get into our Claude organization because of the IP restriction. Who's able to let her in?**

Any admin or owner who is connected from a network already on the IP allowlist (a beta feature) can add her address to the list. The role that counts depends on the product. For a Claude Enterprise organization on claude.ai, it must be an owner or primary owner, because Enterprise admins can't change the list. For a Claude Platform organization, an admin or owner does it in the Claude Console. Add the public address that her office traffic leaves from, not a private one, then click **Save** and confirm. The change can take up to 15 minutes to apply.